# Code review: a script that runs Claude Code under organization settings

A teammate submitted this script for an organization whose settings, including the server-managed settings its administrator maintains, must load before a Claude Code session starts.

```bash
export CLAUDE_CONFIG_DIR=/opt/build/claude-config
claude -p "Summarize the failing tests" > summary.txt
publish-report summary.txt
```

**Comment 1: check the exit status.** The dialog titled `Claude Code can't start this session yet` closes and starts the session as soon as the settings load. Non-interactive mode (`-p`) and background sessions behave differently: Claude Code prints the message and exits with status 1. Stop the script on failure:

```bash
claude -p "Summarize the failing tests" > summary.txt || exit 1
```

**Comment 2: the build machine is on the corporate network.** If the message says `could not connect` or `the reply came from a network proxy, not Anthropic`, check connectivity and have IT permit HTTPS to both `api.anthropic.com/api/claude_code/policy_limits` and `api.anthropic.com/api/claude_code/settings`, then run the command again.

**Comment 3: plan for approval.** When managed settings need approval and a command cannot read from the keyboard, which can happen with piped or redirected input, the security approval dialog cannot be shown. The command halts before changing anything and prints "Your organization's managed settings need your approval, which couldn't be asked for here." Run `claude` in a terminal, approve if the dialog appears, and rerun. Approvals are stored in the configuration directory, so use the script's user and the same variable:

```bash
CLAUDE_CONFIG_DIR=/opt/build/claude-config claude
```